# Exercises: translating Managed Agents calls between SDKs

Claude Managed Agents (beta) can be driven from Python, TypeScript or Go. Python and TypeScript use the same method names under `client.beta.*`. Go starts from `client.Beta.*`, capitalizes each name and renames three verbs: `New` for `create`, `Get` for `retrieve` and `StreamEvents` for `stream`.

**Exercises.** Translate each Python path into the language given.

1. `client.beta.agents.update` into Go
2. `client.beta.agents.versions.list` into Go
3. `client.beta.sessions.retrieve` into Go
4. `client.beta.sessions.threads.events.stream` into Go
5. `client.beta.sessions.resources.add` into Go
6. `client.beta.vaults.credentials.create` into Go
7. `client.beta.deployment_runs.retrieve` into TypeScript

**Solutions.**

1. `client.Beta.Agents.Update`. This is the call that changes an agent. The remaining agent methods in Python are `create`, `retrieve`, `list` and `archive`.
2. `client.Beta.Agents.Versions.List`, which reads the versions of an agent.
3. `client.Beta.Sessions.Get`. The session resource also has `create`, `update`, `list`, `delete` and `archive` in Python.
4. `client.Beta.Sessions.Threads.Events.StreamEvents`. Threads are one of three resources nested in sessions, and their own methods are `list`, `retrieve` and `archive`. The other two are `sessions.events` (`list`, `send`, `stream`) and `sessions.resources`.
5. `client.Beta.Sessions.Resources.Add`. The answer is not `New`, because session resources use `add` where other resources use `create`. Their other methods are `retrieve`, `update`, `list` and `delete`.
6. `client.Beta.Vaults.Credentials.New`.
7. `client.beta.deploymentRuns.retrieve`. The method name carries over, while the resource is written `deployment_runs` in Python and `deploymentRuns` in TypeScript. It is read-only, offering just `list` and `retrieve`.